Creating and starting a live encoding on Bitmovin can follow one of several routes: RTMP, redundant RTMP, SRT, or a custom template built from a use case the user describes in free text. In the Bitmovin plugin for Claude, the skill that walks a user through this process is `bitmovin-encoding-live`.